# Questions about `private_key_jwt` and localhost MCP clients

These answers concern Client ID Metadata Documents, the HTTPS-hosted JSON files whose URL serves as a client's OAuth `client_id` in the Model Context Protocol (MCP). They reflect SEP-991, created 2025-07-07, a Final proposal preserved as a historical record.

**Is "none" the only usable `token_endpoint_auth_method`?**
No. Public clients use "none", but `private_key_jwt` is also possible, since client metadata can provide public key information.

**Why does that matter for clients that redirect to localhost?**
A metadata document alone cannot prevent localhost impersonation. An attacker can name the real client's metadata URL as `client_id`, bind to the same local port, and capture the authorization code when the user approves. The server sees the right document and the user sees the right client name, so the attack is hard to notice. The mitigations below rely on signed JWTs (JSON Web Tokens).

**How would platform attestation help?**
With iOS DeviceCheck or Android Play Integrity, the developer runs a backend service that consumes the platform's signatures and returns a JWT. The client uses that JWT as its `private_key_jwt` authentication. This could address the attack, but such attestations are not universally available.

**What if the platform has no attestation?**
The developer can host a server-side component that signs short-lived JWTs, used together with JWKS (a JSON Web Key Set). The component may establish the client's identity another way, such as through the client's standard login flow. This makes the attack more expensive.

**Does a short lifetime close the hole?**
It reduces the risk of credential compromise and replay without eliminating it. An attacker could still proxy requests to the legitimate client's signing endpoint.